A family physician saw a patient for the ongoing management of one serious chronic illness. The appointment covered a lot, and he wonders whether the visit can be billed more than once or whether anything else reflects that complexity.

Anthropic's procedure-coding skill, from the anthropics/healthcare repository, addresses this under evaluation and management (E/M), the category for the visit itself, whether office, emergency, observation, inpatient or consultation. Its rule is one E/M code per encounter. The exception is a separately identifiable service, which must be documented.

For his case the skill points to a different route. When a visit is for ongoing management of a single serious or complex chronic condition, the complexity add-on may apply alongside the office E/M code. The word is "may", so the add-on is a possibility to check for this kind of visit, and it accompanies the office E/M code without replacing it.